The permission to create a Claude Code agent proxy credential can come from a built-in Owner or Admin role, or from a custom role assigned in Roles & permissions. The Compliance API feed (`GET /v1/compliance/activities`) separates the two with one boolean: false for the built-in roles, true for a custom role. A direct channel-manager assignment (`via_account_assignment` true) also leaves it false. That boolean is `via_entitlement_leg`, found in the optional `authorization_basis` object on a `ccr_agent_proxy_credential_created` activity.